Keeping the approved policy file untouched is the reason a redraft in Anthropic's regulatory-legal plugin goes somewhere new. Claude is told never to write over `[policy-name].md`; the output is a proposal, saved under the clearly marked draft name `[policy-name]-proposed-redraft-[YYYY-MM-DD].md` or placed in the matter workspace. The document saved there is called a Policy Redraft Memo, and the skill that produces it is `/policy-redraft` in the anthropics/claude-for-legal repository.